Anthropic's Claude Opus 5.6 migration guide is written for code that calls the Messages API. Developers who run Claude Managed Agents use a different procedure: the steps for moving an agent to a new model. For Messages API code, editing the model ID may be only part of the work, because a request that succeeds on the current model can come back from Claude Opus 5.6 with a 400 error.